**Can we keep separate chat and Cowork indefinitely?**

*"We turned Chat and Cowork unified off and saved cloud code execution off too. That holds permanently, right?"*

No. On February 1, 2027, the separate chat and Cowork experience ends for Claude Team organizations, except those with zero data retention. Your organization moves to unified Claude, and **Cloud code execution and file creation** is on even if it was saved off.

Owners keep several controls afterward: they can still limit network access, connectors, scheduled tasks, and Computer access.

Before that date, ask users to open each Cowork task on their computer that they want to keep and type:

```
/export
```

The command has to be typed in every such task individually.